**An agent interface that goes quiet between tool calls**

Opus 5.5 and Sonnet 5.5 write brief progress updates between tool calls in an agent loop, yet a user may never see them. The Claude API delivers these updates as thinking, which the default `display` value of `"omitted"` withholds from the client. Getting the notes back readable, without exposing the reasoning, takes the header `thinking-display-updates-2026-08-18` and a thinking `display` value that is in beta: `"updates"`.